Domain entries, the allow and block rules in a Claude Tag Bundle, apply only to requests that go through Agent Proxy. In an environment that Anthropic hosts, several kinds of traffic fall outside them: pages that Claude opens with its fetch tool, plain HTTP requests and some package installs. The environment's network access setting controls those requests, and a domain entry neither allows nor blocks them. The entries are created with the Claude Tag API, which is in beta and available to Claude Enterprise organizations only.